After a food truck's summer route ended, its developer archived the agent's route notes. Weeks later the owner asks for three things: a printout of the old notes, removal of one outdated entry, and a fresh planning session that uses the same notes and adds to them.

The notes are in a Claude Managed Agents memory store (beta), persistent memory that outlives sessions, and `POST /v1/memory_stores/{memory_store_id}/archive` changed what it permits. Reads, deletes and redaction through the API still work on an archived store, so the printout and the removal go ahead. Writing to it is no longer possible, and neither is attaching it to a new session, so the third request cannot use this store.

There is no unarchive. The developer can read the old memories, create a new store with `POST /v1/memory_stores`, and recreate them there. These calls use the `agent-memory-2026-07-22` beta header.